`resultType` is a string field on Model Context Protocol (MCP) results, including the `SubscriptionsListenResult` returned for `subscriptions/listen`. It indicates the type of the result so that the client can determine how to parse the object. Servers implementing protocol version 2026-07-28 MUST include it. For backward compatibility, a client that receives a result from a server on an earlier protocol version, which does not include the field, MUST treat the absent value as `"complete"`.